Older files from a long cloud or Remote Control session can be looked up with "Show earlier files", a button that Claude Code 2.1.336 brought to Outputs in Claude Code on the web. Outputs also places published artifacts higher than files. For scheduled tasks, the GitHub trigger editor now has a single repository menu with the task's own repositories at the top, taking over from a second menu that sometimes showed underneath.